**Someone told me Windows-MCP is only mouse clicks and screenshots. Is that the whole tool list?**

It is considerably longer. Windows-MCP, the open-source MCP server that connects Claude to the Windows operating system, provides 18 tools according to its Claude marketplace listing. In the listing's order they are App, PowerShell, FileSystem, Screenshot, Snapshot, Click, Type, Scroll, Move, Shortcut, Wait, Scrape, MultiSelect, MultiEdit, Clipboard, Process, Notification and Registry. Click and Screenshot are therefore just two of the 18, and they appear alongside tools such as PowerShell, FileSystem, Process and Registry.